An IT manager reviewing desktop software for his agency has two questions about an AI tool. Is the government edition a separate program from what businesses run, and what kind of environment delivers it? For Claude for Government Desktop, Anthropic's July 7, 2026 announcement answers both. On the first question, the product is built on the same application that Anthropic's commercial customers use. On the second, it is delivered through a FedRAMP High authorized environment. In his review he can record these as two distinct facts: the application base is shared with the commercial product, and the phrase "FedRAMP High authorized" describes the environment through which it is delivered. He should also note that Claude Code and Claude Cowork were announced there in public beta.